**How do I see what rate limits apply to one particular workspace through the API?**

Use the Claude API's List Workspace Rate Limits endpoint. It is a GET request to `/v1/organizations/workspaces/{workspace_id}/rate_limits`, and the `workspace_id` path parameter is a string holding the ID of the workspace you want to inspect. The response contains a `data` array of rate-limit entries plus a `next_page` cursor.

```bash
curl https://api.anthropic.com/v1/organizations/workspaces/$WORKSPACE_ID/rate_limits \
    -H 'anthropic-version: 2026-10-21' \
    -H "Authorization: Bearer $ANTHROPIC_API_KEY"
```

Called this way, with no query parameters, the endpoint reports only limits that have a workspace-level override. Add `include_inherited=true` if you also want the values the workspace takes from its organization.